Creating or updating an invoice, bill, payment or journal entry in QuickBooks Online or Xero can be done from Claude, and the same holds for credit memos, estimates, purchase orders and sales receipts. A listing in the Claude marketplace on claude.com calls this writing back, the step that follows pulling reports and searching records. The plugin that offers it is NumbersGame MCP.